**Q: A colleague told me MCP servers must never log to stdout, full stop. Mine is written in C# and runs over HTTP. Do I have to rip out my console logging?**

No, your colleague overstated the rule. The ban on standard output covers Model Context Protocol (MCP) servers that use the STDIO transport, where text written to stdout by `Console.WriteLine()` or `Console.Write()` corrupts the JSON-RPC messages and breaks the server. An HTTP-based C# server is a different case: logging to standard output is fine there, because it doesn't interfere with HTTP responses. You can leave your logging in place. Should you later run the same code over STDIO, the stdout writes would have to go, replaced by a logging library that targets stderr or files.